# The Fn key for Claude artifact shortcuts on a Mac laptop

Fn supplies keys that a Mac laptop keyboard doesn't have when you use Claude artifact shortcuts:

- Fn+Left arrow is Home.
- Fn+Right arrow is End.
- Fn+Up arrow is Page Up.
- Fn+Down arrow is Page Down.

Fn is also needed for function keys if the top row is set to brightness and volume, as in Fn+F6 or Fn+Shift+F10.